**Three things Claude receives when a saved workflow runs**

To repeat a recorded computer or browser task, Claude is given what the user wants, the screenshots taken during recording, and an explanation of the demonstration's format. That explanation, called the context block, covers how to read screenshots that carry annotations and what to do when the current interface no longer matches them. The three parts are assembled into one message at the moment a user triggers the saved workflow. In its May 13, 2026 best-practices article on computer and browser use, Anthropic rates the construction of this playback prompt as the most important piece of the demonstration pattern.